Prompt caching prices on Claude Sonnet 5.5 sit on both sides of the $2 per million token (MTok) base input price. Writes cost more than the base: $2.50 / MTok for a 5-minute cache write and $4 / MTok for a 1-hour cache write. Reads cost far less, at $0.10 / MTok, a figure specific to this model since read pricing varies by model. Only prompts of 512 tokens or more can be cached on Claude Sonnet 5.5.